**Custom data retention controls (Claude Enterprise)**

Custom data retention controls are a feature of the Claude Enterprise plan. They let an organization manage how long Claude stores two kinds of data: conversations, also called chats, and projects. The feature is available to Enterprise plan customers, and setting a period requires the Primary Owner or Owner role. Once data passes the period that the organization has chosen, it is permanently deleted and cannot be recovered.